Your competitor-research agent hops between two web pages, and you worry that it will spend an extra call asking which tabs exist after every click. The browser use tool (`browser_toolset_20260801`) avoids that round trip.

When your `tool_result` holds both text and a `browser_state` block, the structured list of tabs that your application maintains, the API appends a `Tab Context` footer to your text after a blank line:

```text
Tab Context:
- Executed on tab_id: tab-1
- Available tabs:
  • tab_id tab-1: "Documentation" (https://example.com/docs)
  • tab_id tab-2: "Pricing" (https://example.com/pricing)
```

Claude receives the new state in that same result, with no separate `list_tabs` call. The footer differs from `list_tabs` output in one visible way: `list_tabs` appends `(current)` to the active tab, and the footer's tab lines carry no such marker. This applies to members other than the tab-management ones, and `zoom` results never get the footer.